# How to rule out network problems with a Claude MCP connector

A connector is an MCP (Model Context Protocol) server that people use from Claude on claude.ai or in the desktop app. When a connection to your server fails, run Anthropic's diagnostic checklist before you file an issue. Its seven items follow the order in which Claude meets them while connecting: public DNS resolution, public reachability, no redirect, no WAF block, discovery metadata, cross-host hint, and collecting the reference ID. The steps below cover the first four.

**1. Resolve the hostname from outside your own network.**

```bash
dig +short your-server.example.com
```

The answer must be a globally routable address. claude.ai connects from Anthropic's servers over the public internet, so a lookup made inside your network can mislead you.

**2. Confirm that the endpoint answers from a public network.**

```bash
curl -i https://your-server.example.com/your-mcp-path
```

A `401` or `405` passes this check. A timeout or a refused connection fails it.

**3. Look for a redirect.**

```bash
curl -sI https://your-server.example.com/your-mcp-path
```

The response must not be a `3xx` redirect to a different host. When it is one, register the redirect target as the connector URL in place of the original address.

**4. Check for a firewall block.** A web application firewall (WAF) in front of your server can reject Claude's requests. Search your edge logs for `403` or `429` responses, and allowlist Anthropic's published egress IP range if needed.

With all four passing, continue to the OAuth discovery metadata, then the cross-host hint, and finally the reference ID.